When a repository holds instructions for several coding agents, Claude Code has to decide which set to follow. Its default rule favors its own files: a single `CLAUDE.md`, `.claude/CLAUDE.md`, or `CLAUDE.local.md` found where you're working, or in any parent directory, makes Claude read the `CLAUDE.md` files instead. Only with none of those three around does Claude fall back to `AGENTS.md` as the project's instructions. That fallback needs Claude Code v2.1.277 or later.